**`cargo add anthropic` worked. Is that the whole setup for calling Claude from Rust, or am I missing pieces?**

One more crate is needed. Anthropic's Rust SDK for the Claude API, currently in beta, exposes only async methods, so your program needs the Tokio runtime to drive them. The complete setup is two commands:

```bash
cargo add anthropic
cargo add tokio --features macros,rt-multi-thread
```

Check the machine as well. The build calls for Rust 1.94.1 or a later release, and a C compiler has to be present. There is no blocking version of the interface to switch to, so even a one-request script is written as async code, typically under `#[tokio::main]`.